**What's actually inside the file `drop_block_probe.py --json` writes? Are the chats in there?**

No message content is stored. The probe replays captured requests against the Claude API to test preserved thinking, the check that ties each `thinking` block to the conversation before it on models such as Claude Mythos 5.2. Its `--json` output records request ids, statuses, entries, headers, digests, token counts and file names. That makes it shareable in a way the raw captures are not, with one step first: search the file for part of your API key or token before you hand it to anyone.